HIPAA readiness does not depend on deleting data right away. On the Claude API, this arrangement for protected health information (PHI) puts a wider set of privacy and security safeguards in place than zero data retention (ZDR) does. Those safeguards are encryption, access controls, and audit logging, and they protect PHI throughout its lifecycle. ZDR works on another principle: prompts and responses are not stored at rest once the API response is returned, apart from what is needed to comply with law or combat misuse.